**When I archive a tunnel certificate, do I just get an empty OK back, or is there an object? I'm trying to work out what type to expect in my client code.**

You get an object. The Archive Tunnel Certificate endpoint of the Claude API's Tunnels API, `POST /v1/tunnels/{tunnel_id}/certificates/{certificate_id}/archive`, returns a `BetaTunnelCertificate`. That object represents a CA certificate attached to a tunnel, and in the JSON response its `type` field reads `"tunnel_certificate"`.

Have your client parse the body as a `BetaTunnelCertificate` instead of treating it as empty. The request needs the `anthropic-beta: mcp-tunnels-2026-06-22` header, and since the Tunnels API is in research preview, it may change without a deprecation period.